**Judging whether teams value Claude Code's suggestions**

An organization that wants to know whether its developers find Claude Code's suggestions worthwhile can look at how often they accept them. That share, expressed as a percentage of all Claude Code suggestions, is the code acceptance rate, labeled "Suggestion accept rate" in Claude Code usage analytics. The analytics feature serves Team plans, Enterprise plans and the Claude Console, and individual Pro, Max and Ultra plans do not have it at this time. Usage metrics cover the current calendar month and reset when a new month begins.